**What happens when sandbox dependencies are missing**

If sandboxing is requested with `enabled: true` in the Claude Agent SDK for TypeScript but its dependencies are absent, `query()` returns an error result and stops. Release 0.2.91 made this the default, ending the earlier behavior of silently continuing without a sandbox. A developer who prefers graceful degradation can opt back in:

```ts
sandbox: { enabled: true, failIfUnavailable: false }
```

The field behind both behaviors is `failIfUnavailable`, whose default became `true` in that release.